**I'm planning a migration with a Claude Code workflow and want it to stop after the analysis so I can approve the plan before any edits happen. How do I add a checkpoint?**

A single run can't do that. Dynamic workflows, the scripts Claude writes to orchestrate many subagents, take no user input while they're running. A run pauses by itself in just two situations: when an agent raises a permission prompt, and when it waits on a usage limit.

Split the job to get your sign-off point. Make the analysis one workflow and the edits a second workflow, review what the first returns, and start the second once you approve.